At an architecture studio, the IT lead, Benedikt, circulated a memo asking staff to connect only their project folders to Claude and to stop adding their own plug-ins. A memo enforces nothing, and the studio's laptops are already enrolled in a device management (MDM) tool.

The device policy for the Claude desktop app fits here. It applies to the new unified Claude experience (Chat and Cowork unified, on Enterprise plans), where members can link their computers through the desktop app so Claude can work with local folders, local MCP servers, and applications.

Benedikt sets the policy in the MDM tool. On managed computers, it:

- limits which folders can be connected
- disables user-added local MCP servers and extensions
- can require sign-in to the organization
- can turn off computer use, the capability that lets Claude use a person's computer through Claude Desktop